**Three colleagues, three vanishing logins in the browser**

At a small nonprofit, three people edit documents in Office on the web, and all keep losing their Claude login. Ines has a strict cookie setting, Marc prefers Safari, and Leila always opens a private window.

Each habit is a likely cause for the Claude for M365 add-in, whose storage browsers treat as third-party in Office on the web. For Ines, a browser setting or policy that blocks third-party cookies or site data is likely to prevent the add-in from saving the sign-in at all. For Marc, Safari retains an embedded site's storage only until it quits, so every quit probably drops his sign-in. For Leila, closing the private window is likely to remove it.

The fix for all three is a normal window in a browser other than Safari, using a profile that keeps site data and allows it for embedded sites.